Before an AI system's risks are weighed, an assessment has to say what the system is. That means a plain-English, non-marketing account of what it does, plus the model or vendor providing the AI. It also means a deployment mode (Assistive, Augmentative or Automated), an output type (text, score, classification, recommendation or action) and a status (Not started, Pilot or Production). These entries fill "System description" in the default AI impact assessment template of aia-generation, a skill in the ai-governance-legal plugin from anthropics/claude-for-legal.